**Our computer use config still declares the older tool version that we set up for Claude Sonnet 5. Backward compatible with Claude Opus 5.6, right?**

No. A Claude Opus 5.6 request declares the `computer_toolset_20260801` toolset for computer use, and declaring an earlier tool version can return a 400 error from the Messages API.

Swapping the declaration isn't the whole job for you. Moving to this toolset also changes the agent loop, meaning your code that drives the computer use session, when you come from Claude Sonnet 5 or from Claude Opus 5, 4.8, 4.7, 4.6, 4.5 or 4.1. Plan to update the loop together with the toolset declaration and the model ID, `claude-opus-5-6` on the Claude API.